**Troubleshooting: third-party cookies on Anthropic's websites that cannot be refused**

*Symptom.* You have set your privacy choices on anthropic.com or claude.ai, yet the browser still shows cookies from other companies.

*Likely cause.* Being third-party does not make a cookie optional. Anthropic's necessary cookies deliver basic functionality, such as authentication, site preferences and security, and they cannot be refused. Five outside providers set cookies in that category: Stripe, Cloudflare, Google, Intercom and YouTube.

*Check.* Compare the names you see with these necessary cookies:

- **Stripe:** `__stripe_mid`, for security, 1 year.
- **Cloudflare:** `__cf_bm` (30 minutes) and `cf_clearance` (1 year), both for security.
- **Google:** various functionality and security cookies on google.com, with various lifespans.
- **Intercom**, on anthropic.com and claude.ai: `intercom-device-id-#######` for functionality and security (9 months), and `intercom-id-#######` and `intercom-session-#######` for support preferences (1 week each).
- **YouTube**, on anthropic.com and claude.com: `__Secure-YEC` and `__Secure-YENID` (13 months); `__Secure-ROLLOUT_TOKEN`, `__Secure-YNID`, `VISITOR_INFO1_LIVE` and `VISITOR_PRIVACY_METADATA` (6 months); and `YSC`, which lasts for the session.

*Outcome.* A match means that the cookie is necessary by Anthropic's classification, and no privacy choice refuses it. This holds even for `VISITOR_INFO1_LIVE`, whose stated purpose is "Security Advertising". Google needs a closer look, because it also provides analytics and advertising cookies, which fall outside the necessary category.